Having the Claude task pane appear automatically as an Excel, PowerPoint, or Word document opens depends on a request stored inside the file. Microsoft limits support for this behavior to centrally deployed or sideloaded add-ins, and to people who have that add-in already. The Claude for M365 add-in makes the request to Office by writing the add-in setting `Office.AutoShowTaskpaneWithDocument` into the document.